Returning from leave, Yuki finds that the site where her fintech team's React components used to be published is gone, and she needs to ship an updated date picker to the designers.

Standalone Claude Design at claude.ai/design has closed. For a repository that synced there, Claude Code's `/design-sync` command can publish to the artifact that the design system moved to, once it has the link:

1. Open **Design systems** settings at claude.ai/settings/design-systems, select the design system and copy the artifact's link.
2. If someone else owns the artifact, ask them to make you an editor.
3. Run `/design-sync` in the repository.
4. When Claude asks where to sync, answer with the link.

Claude then shows the files to replace or remove. Yuki should check them before confirming, since this sync's changes to the artifact can't be undone.